**Q: A teammate insists we hide part of our eval tasks from the automated cost search in Claude Code. Isn't that overkill? This isn't model training.**

Your teammate is right. A search run with `/claude-api hillclimb` (a Claude API skill command) can land on changes that only suit the tasks it looked at. The protection is a held-out split, meaning a group of tasks the search never reads. Adoption of each change is judged on that split, so the confirmation step exposes anything that fit only the visible tasks. This happened in practice: in Anthropic's tau2-bench retail run on earlier models, the held-out confirmation caught the search's prompt edits, which brought no durable gain.